A total of 2453 plugins appears on the Claude marketplace's Plugins page (claude.com/marketplace/plugins). The stated purpose of these plugins is to carry the tools a person already works with into each conversation with Claude. Someone looking for such a plugin, whether for a JavaScript project or for client meeting preparation, would find the listings at that address.